The Everlaw integration for Claude, according to its listing in the Claude marketplace, combines Everlaw's AI and analytics with a user's Claude-based workflows. The listing says that once Everlaw is connected to Claude, users can search, analyze and pull case insights "in seconds" directly from their documents. These descriptions, including the speed, are claims made in Everlaw's own listing.